**Deploying MCP Tunnels with kubectl or kustomize instead of `helm install`**

Some teams prefer to render Kubernetes manifests and apply them on their own, using `kubectl apply` or kustomize overlays. MCP Tunnels, currently in private beta, accommodates this with `helm template`, provided two things are handled outside the chart. The tunnel has to be provisioned through the Tunnels API as a separate step, and its credentials must already exist as Secrets, named in `external.tunnelTokenSecretName` and `external.serverCertSecretName`. This arrangement is called external mode, and setting `setup.enabled: false` in the values file turns it on.